**Q: Some of what came up in my session only matters for my own machine. If I run `/revise-claude-md`, does everything end up in the file my whole team sees?**

Not necessarily. The `/revise-claude-md` command in the claude-md-management plugin, from Anthropic's claude-plugins-official repository, tells Claude to decide where each addition belongs, and it distinguishes two files:

- `CLAUDE.md` is for team-shared content and is checked into git.
- `.claude.local.md` is for personal, local-only content and is gitignored, so git does not track it.

The decision is made per addition. A testing approach the whole team uses fits `CLAUDE.md`, while a configuration quirk that affects only your machine fits `.claude.local.md`. Claude shows each proposed change under the name of its target file before you approve any edit.